**Q: I just installed claude-tag-troubleshoot and I'm still finding my way around. What kinds of questions is its config-guide skill supposed to handle?**

The config-guide skill in the claude-tag-troubleshoot plugin names its intended situations in the `when_to_use` field of its frontmatter. It is meant for a user who asks any of the following:

- how to set up @Claude, the agent that responds when tagged in a connected chat surface
- how agent scopes, agents or profiles work
- how configuration inherits across workspace and channels
- how to add a GitHub repo or a connection
- what the best practice is for read versus write access

A question such as "How does my channel inherit settings from the workspace?" fits the third item, and "How do I add a repository for @Claude?" fits the fourth.